When the answer is likely in one particular file, mentioning that file by name helps Claude narrow where it looks. A user might ask, "What does the onboarding guide say about the first week?" instead of leaving the document unnamed. This optional technique is recommended for Claude projects on paid plans (Pro, Max, Ultra, Team, and Enterprise) that have switched to retrieval augmented generation, or RAG.